Platelets of ≥75 × 10^9/L and hemoglobin of ≥9 g/dL are the recovery marks for low platelets and Grade 4 anemia respectively. Thrombocytopenia at Grade 4 (<25 × 10^9/L) or with bleeding resumes one level down; at Grade 3 (25-<50 × 10^9/L) the dose stays the same unless recovery runs past 7 days. Life-threatening Grade 4 anemia means hold, transfuse and reduce one level, whereas Grade 3 (hemoglobin <8 g/dL) stays on treatment with transfusions as needed. These template values, meant for preliminary protocols, come from the hematologic toxicity table in the clinical-trial-protocol skill of Anthropic's anthropics/healthcare repository.